**Counting silent steps to prompt an update**

An application can notice that its Claude agent has stopped reporting by keeping a count of tool-calling steps that pass with no note for the user. Its response to the silence is a system message, scoped to the turn, that requests an update from Claude. Counting plus a turn-scoped system message is the Claude Platform pattern titled "Reminding a quiet agent to send progress updates". It targets progress updates, the beta between-tool-call notes written by supported models such as Claude Fable 5.2, and it is an alternative to asking in the system prompt.